**Sorting a list of Claude workloads before an Enterprise Frontier Safeguards rollout on Agent Platform**

A company that runs several Claude workloads on Google Cloud's Agent Platform can check each one against the limits of Enterprise Frontier Safeguards (EFS) before planning anything else. EFS is a beta feature. For the prompts and responses that it covers, it places encrypted copies in Cloud Storage buckets that belong to the company's own Google Cloud project.

The first check applies to the whole organization. A company that has signed a Business Associate Agreement (BAA) with Anthropic cannot currently get EFS on this platform, so the exercise ends there.

Content comes next. Any workload whose traffic includes protected health information (PHI) stays off EFS. A BAA with the cloud provider makes no difference to this rule.

The third check is how the workload calls the model. Jobs that use batch prediction fall outside EFS. For the remaining workloads, compare the endpoint and the model with the setup guide that the Anthropic account team supplies, since EFS covers only what that guide lists.

The fourth check is who receives the feature. When the aim is to offer EFS to the company's own customers, the regular Agent Platform setup is the wrong procedure, and the Google Cloud setup steps for platforms apply.

Record one more limit alongside the list: requests to Claude Models on Google Cloud (Google managed) are outside the coverage of Access Transparency.